Omar runs a penetration testing group whose organization was approved for Anthropic's Cyber Verification Program. He read that it applies on its own, yet his group's workspace in the Claude Console is marked with an issue and data retention is off there.

The Cyber Verification Program does apply automatically, but only to workspaces that meet its requirements, and data retention is the one to fix here. An organization Admin opens the workspace, selects Manage, then Privacy controls, and turns on data retention. The Admin then goes to "Manage," then "Programs," where the Qualifications panel shows the requirements, and selects "Rerun." With the requirement met, the program shows Active for that workspace. Until then, the program does not apply to API traffic from Omar's workspace, even though the organization is approved.